Priyamvada maintains a catalog of add-ons for her engineering firm's Claude organization. She checks it by eye with a checklist taped to her monitor, sometimes looking at a packaged archive and sometimes at the repository, and she wants code to do the check.

The Anthropic Python SDK validates a plugin marketplace with either of two beta methods on `client.beta.organization.plugin_marketplaces`. `validate_archive(**params)` sends POST /v1/organizations/plugin_marketplaces/validate_archive, and `validate_repository(**params)` sends POST /v1/organizations/plugin_marketplaces/validate_repository. Both return a `BetaPluginMarketplaceValidationReport`, so her script deals with one result type whichever method it calls. Neither endpoint has a marketplace ID in its path. Below, `client` is the SDK client and the two dictionaries hold each method's keyword parameters.

```python
marketplaces = client.beta.organization.plugin_marketplaces
report = marketplaces.validate_archive(**archive_params)
report = marketplaces.validate_repository(**repository_params)
```